After a merger, two game studios share one codebase that generates dialogue for side characters. Both use Claude through Google Cloud, but one studio signed up for the variant run by Anthropic and the other for the variant run by Google. The lead programmer wonders whether one studio will lack the direct prompting interface that the dialogue generator is designed around.

Neither studio lacks it. That interface is the Claude Messages API, which offers direct model prompting access and fine-grained control. It is supported on Claude Models on Google Cloud (Anthropic managed) and on Claude Models on Google Cloud (Google managed). In both variants its status is "Available" for all models, and in both it is stable. The programmer can therefore keep the Messages API as the basis of the dialogue generator for both studios, without moving either one to the other variant to get it.